An IT administrator named Olu keeps an inventory of every integration his colleagues add to Claude. The product team has asked to connect their customer feedback system, and he needs the exact list of functions it exposes.

The Enterpret listing in the Claude marketplace publishes that list. Enterpret connects a company's unified customer feedback, held in its Enterpret customer context graph, to Claude, and the integration provides eight tools:

```
get_organization_details
get_graph_schema
run_graph_query
search_graph_values
get_query_examples
search_graph_fields
find_user_quote
resolve_taxonomy_scope
```

Four of the names contain the word "graph": get_graph_schema, run_graph_query, search_graph_values and search_graph_fields. Olu copies all eight into his inventory exactly as spelled. His colleagues won't need a query language themselves, since Enterpret's listing says that users just ask.